**Q: Our Claude apps gateway is running. How do I get the first developer's Claude Code signed in to it?**

Add three keys to the managed settings file on that developer's machine, with `forceLoginGatewayUrl` set to the `public_url` value from your gateway config:

```json
{
  "forceLoginMethod": "gateway",
  "forceLoginGatewayUrl": "https://claude-gateway.internal.example.com",
  "parentSettingsBehavior": "merge"
}
```

Next, start a Claude Code session and run `/login`. The first two keys open it on the **Cloud gateway** screen with the URL filled in. Press Enter there, then complete the sign-in in the browser. A TLS fingerprint prompt appears on first connect.

Those keys are needed because the terminal's login picker has no gateway option. Both the developer's machine and the Claude apps gateway server must run Claude Code v2.1.195 or later.